**Attribution lines as work items**

An attribution line is a single line of `prefix_diff.py` output that identifies one edit to history already sent to the Claude API. On preserved-thinking models such as Claude Mythos 5.1, such edits invalidate later `thinking` blocks. A harness that grew over time usually stacks several causes on the same request, and in that case the line replaces the pattern as the unit of work. Run the script on every conversation's first-break pair (the two requests between which reasoning first broke), rank the printed lines, and give each line a separate diff.